**How to plan a multi-tool agent for Claude Sonnet 4.6 or Claude Opus 4.6**

**Step 1: Match the model to the work.** For everyday tasks that need both speed and intelligence, look at Claude Sonnet 4.6, the balanced model launched on February 17, 2026. It searches better as an agent while spending fewer tokens, supports extended thinking, and shipped with a 1M token context window in beta. For complex agentic tasks and long-horizon work, look at Claude Opus 4.6 from February 5, 2026. If you pick Opus 4.6, design without prefilled assistant messages (replies you begin on the model's behalf), because it does not support them.

**Step 2: Decide how Claude finds its tools.** When the catalog is large, add the tool search tool so that Claude can discover and load tools when it needs them.

**Step 3: Decide how Claude calls its tools.** When one task touches several tools, programmatic tool calling lets Claude invoke them from within code execution. The gain is lower latency and fewer tokens. This feature and the tool search tool both debuted in beta on November 24, 2025.

**Step 4: Skip obsolete beta headers.** Examples written during the beta period may include them. On the Claude API, neither programmatic tool calling nor the tool search tool has required a beta header since February 17, 2026. The same date freed web search, web fetch, code execution, tool use examples and the memory tool. If the agent uses fine-grained tool streaming, that has been header-free on all models and platforms since February 5, 2026.